**Is there a Claude plugin that works with Google Search Console, and will it change anything in my account?**

Yes, there is one. "Google Search Console – Automations.app" is a plugin listed in the Claude marketplace on claude.com, and its listing describes it as 12 read-only Search Console skills. Read-only means the skills are for reading and analyzing data, not for editing it. The listing names six areas of work: SEO reporting, click-drop diagnosis, CTR (click-through rate) opportunities, URL inspection, indexing and sitemaps. Each skill handles a specific job. Among them, `gsc-performance-baseline` summarizes clicks, impressions, CTR and average position over comparable periods, `gsc-click-drop-diagnosis` investigates a decline in clicks or impressions, and `gsc-page-indexing-triage` interprets the Page indexing report.